A farm's irrigation controller takes typed requests such as "water the north field for twenty minutes." Its Java developer asks Claude to answer in sentences and then searches those sentences for field names and numbers before opening a valve.

Tool use on the Claude API replaces that parsing. It integrates external tools and functions into the model's responses: when appropriate, the model can output instructions for calling a tool, with parameters, in place of plain text. The developer defines a JSON schema for each tool, here one for starting irrigation with a field and a duration. The model uses those schemas to determine when and how to use the tools.

In the Anthropic Java SDK, a tool can be derived from a Java class and added with `MessageCreateParams.Builder.addTool(Class<T>)`. The application then calls the tool when the response requests it.